Fable 5, 5.1 and 5.2 and Mythos 5, 5.1 and 5.2 never accept `thinking: {type: "disabled"}`. The Claude API returns HTTP 400 for that explicit setting whatever the effort level, so lowering effort won't get the request through. Remove the `thinking` param from the request altogether. Opus 4.8 and Opus 4.7 behave differently here, since both of them accept the explicit `disabled` value.